**Q: My understanding is that QuickDesign's UGC pipeline keeps the avatar's voice the same across clips by reusing audio from the first clip. Have I got that right?**

Yes. The UGC video pipeline in the QuickDesign skill (anthropics/claude-plugins-community) builds a video out of multiple Seedance 2.0 R2V calls, where R2V means reference-to-video, and each call produces one segment. Voice continuity is enforced by a fixed rule: the audio extracted from segment 1 is always passed as `--reference-audio` to every later segment. All segments after the first therefore point back to the same voice sample. Once the segments are generated, the pipeline concatenates them with ffmpeg using `-c copy` to produce the finished video.